**Q: I'm scoping a project where HIPAA eligibility is a hard requirement. Could an agent fan the work out through a workflow run?**

No, rule that design out. Workflow runs belong to dynamic workflows, a beta feature of Claude Managed Agents. A workflow is a program that an agent writes to run many agents and combine what they return, and a workflow run is one execution of that program. Claude Managed Agents is not eligible for HIPAA, and the status reaches all of its sub-features, so dynamic workflows and their runs are included. Be careful not to borrow the exception from zero data retention (ZDR). Self-hosted Managed Agents under Legacy ZDR is an exception to the ZDR status. The HIPAA status lists no exception.